Autocomplete hints in a PHP recipe-costing spreadsheet for bakeries are worthless if they arrive late, so the developer wants a failed hint dropped at once. The monthly cost summary is the opposite case and deserves extra tries.

Left alone, the Anthropic PHP SDK retries certain errors up to two times, which makes three attempts per request at most. The `maxRetries` request option changes that count. Setting it to 0 on the client disables automatic retries by default, and a single call can ask for more:

```php
use Anthropic\Messages\Model;
use Anthropic\RequestOptions;

$client = new Client(requestOptions: RequestOptions::with(maxRetries: 0));

$summary = $client->messages->create(
    maxTokens: 1024,
    messages: [['role' => 'user', 'content' => 'Summarize this month of ingredient costs']],
    model: Model::CLAUDE_OPUS_5_6,
    requestOptions: RequestOptions::with(maxRetries: 5),
);
```

Hints sent through `$client` now get one attempt each, while the summary request may be retried five times.